A financial reporting lead at a diversified company is preparing annual results after a business line was discontinued. The company also holds a stake in another firm, and some sales were coded to the wrong division. The final three of six reclassifications in the financial-statements skill, part of the finance plugin in Anthropic's knowledge-work-plugins repository, speak to each point. Results of discontinued operations are reclassified to a separate line item, and the skill's income statement notes add that they are presented net of tax. Equity method adjustments record the share of investee income or loss, which applies if the stake is an equity method investment. Segment reclassifications ensure that transactions are properly classified by operating segment, so she moves the miscoded sales. Qualified financial professionals should review the statements before filing, according to the skill.